**How the unified Claude experience moves from chat to workspace**

The unified Claude experience for Claude Enterprise, which merges Chat and Cowork, begins every conversation as a chat. Claude makes the call to upgrade that chat to a workspace when the task needs to run code, create or edit files, analyze a dataset, or work across connected tools. The same conversation then continues in an isolated cloud sandbox managed by Anthropic, and Claude returns the finished work for review. For questions, brainstorming, and summarizing pasted text, Claude usually stays in chat.